A finance director has been asked to approve more spending on her company's Bing ads. She wants to know whether the current limits and bid targets make sense, and whether extra money would work as hard as the money already committed, without paying to find out. The `microsoft-ads-budget-bidding` skill is designed for that review. It is part of Microsoft Ads Optimizer, a plugin from Automations.app in the Claude marketplace. The skill evaluates five things in Microsoft Ads: budgets, automated bidding, target CPA (cost per acquisition), target ROAS (return on ad spend) and marginal efficiency. It does this without spending money, and it is one of 11 read-only agent skills in the plugin. Marginal efficiency is the item closest to her question about additional spending.